An ID such as `req_018EeWyXxfu5pfWkrYcMdjWG` in an application log identifies a request made to the Claude API. To produce that log entry from Python, code reads an attribute whose name starts with an underscore, which can look like reaching into private state. That impression is wrong here: the Anthropic Python SDK treats `_request_id` as public on its response objects.

```python
message = client.messages.create(...)
request_id = message._request_id  # public property
print(request_id)
```